A new model has just been released, and Tomás, an engineering manager, has to decide whether to switch his product's agent to it. He needs to know more than whether answers look better: he also wants to see what happens to spending, speed and failures, and he can't wait a week to find out.

Descript described a way to get those numbers in its Code w/ Claude 2026 session "Evals for subjective, stateful agents." According to the session description, the team built an eval system, meaning a set of tests for the agent, from real user projects. It is rubric-driven, so results are judged against defined criteria, and replayable, so it can be run again. For each model change, Descript says, it reports five signals in under 6 hours: quality, cost, latency, errors and tokens.